Finding an SSH session in Plan or Manual mode after launching Claude Desktop, when it had been saved in Auto, Accept edits or Bypass permissions, can be expected behavior. It happens when the session moved to Plan or Manual during the time the app was closed, and the app leaves it there. This rule for SSH sessions in Code was part of v6.28899.2, released on 2026-11-19.